**Q: We use Claude Code through the Claude API with auto mode on. Are we still paying for the classifier calls it makes?**

By default, no, as of Claude Code 2.1.278 (September 19, 2026). That release changed auto mode to default to the server-side classifier, which does not charge for classifier overhead. The change covered Claude API and Enterprise users, and also sessions on Bedrock, Vertex, Foundry and gateways.

One exception remains. A session can fall back to a classifier that is billed, and Claude Code warns you when that happens. To see which kind your session uses, run `/status` and read the `Auto mode server` row, which arrived in the same release.